**SonarQube Agent Plugins for Claude Code: what's actually in it?**

Its Claude marketplace listing names three components. The first is a set of namespaced slash commands. The second is a guided skill for setting up the SonarQube CLI, the command-line interface for SonarQube. The third is a startup check for CLI wiring.

Two of those three pieces, the skill and the check, centre on the SonarQube CLI: the skill handles getting it set up, and the check looks at its wiring at startup. Together the components serve the plugin's goal of bringing SonarQube code quality and security analysis into Claude Code.